Students paste photos of handwritten algebra straight into their messages to a homework helper on Claude Opus 5.5. No tool produces these pictures, and the app can't carry an unlimited number, so some cap on media in user turns has to exist. At present the app removes one old photo whenever a new one would exceed the limit.

On the Claude API, preserved thinking checks that the history before a replayed `thinking` block is unchanged, so every removal is an edit (pattern `media_stripped`). Where a user-turn cap is unavoidable, the strip should be deterministic and go down to the cap minus some headroom. With a made-up cap of 20 photos and headroom of 8, the app strips to 12 by a fixed rule, then leaves the history alone until the cap is reached again. Each crossing of the cap remains an edit, and the developer has to accept that.